The contracts `verify` skill in anthropics/healthcare states that "Concurrency changes need racing, not single runs." Racing means spawning at least 16 documents servers in the background with `&` under `/bin/bash`, against a fresh database and also against a warm one, for at least 60 trials each. The skill specifies bash because zsh backgrounding under the CC sandbox emits bogus `nice(5)` failures. For Desktop-side reproduction evidence, it points to a log search:

```
grep LocalMcpServerManager ~/Library/Logs/Claude/main.log
```